Two weeks before closing, a seller sends a due diligence coordinator an updated tenant-and-rent listing for a property. She already has an earlier version from when the offer was made, and she needs to know what moved between the two without checking them line by line.

The Radix Underwriting plugin for Claude has a skill for this, `rent-roll-compare`. It compares two rent rolls for the same Radix deal at two as-of dates and reports what changed. The report covers items including occupancy, move-ins and move-outs, renewals vs. new leases, lease trade-out, rents vs. market and concessions.

The condition to note is that both rent rolls belong to one Radix deal and differ in their as-of dates. Her offer-date and pre-closing versions meet it, so she asks Claude to compare the two and reads the changes in occupancy and concessions first.